**Connecting a Claude Tag gateway while the connection check keeps failing to run**

An admin may need a gateway connected in Claude Tag's **Federated agent access** while the console keeps reporting that the check can't run right now, even after a few minutes' wait and another click on **Run check and connect**. The gateway can still be connected, with no passed check on record until it is removed and connected again at a later time. Doing so takes a written **Reason for skipping** and a click on **Connect without the check**, after selecting the option labeled **Skip the check**.